A PHP developer, a Go developer and a Python developer building the same Claude ticket router all need to drop the customer's message into a fixed prompt template, between an opening `<request>` and a closing `</request>`. Only the variable name differs in Anthropic's example. PHP uses `$ticketContents`. Go uses `ticketContents`, as do TypeScript, C# and Java. Python writes `<request>{ticket_contents}</request>` inside an f-string, taking the value from `ticket_contents`, the argument of `classify_support_request`.